**The one MUST among five general sampling safeguards**

Five general security considerations apply when an MCP server requests an LLM completion through a client, and four of them are recommendations marked SHOULD: approval controls, content validation, respecting hints and rate limiting. Only one is marked MUST, and it binds client and server alike. That obligation is the appropriate handling of sensitive data in the Model Context Protocol's Sampling feature. Further considerations apply when tools are used. Sampling was deprecated in protocol version `2026-07-28`, and new implementations SHOULD NOT adopt it.